**A colleague's screen as a diagnostic**

One question to a fellow member who can attest helps narrow down a comment loading problem in claude.ai: do you see the message too? When comments failed to load for just one user, the colleague might not get it, and reloading can make it go away. That check helps separate the one-user cause from a stored comment that cannot load, the other cause of the Security posture page's message "This attestation may have a comment that couldn't be loaded."